**Code execution is in my `tools` list and so is my database tool, yet Claude keeps calling the tool directly. What's missing?**

Most likely the `allowed_callers` field. In programmatic tool calling on the Claude API, a tool becomes callable from within code execution when its definition includes `allowed_callers` set to `["code_execution_20260120"]`. If you omit the field, it defaults to `["direct"]`.

```json
{
  "name": "query_database",
  "description": "Execute a SQL query against the database",
  "input_schema": {
    "type": "object",
    "properties": {"sql": {"type": "string"}},
    "required": ["sql"]
  },
  "allowed_callers": ["code_execution_20260120"]
}
```

The field strongly guides Claude but is not a hard API-level block on direct calls. Keep your client ready for a direct `tool_use`, and don't treat `allowed_callers` as a security boundary.